**Q: I always figured a 403 from an Anthropic endpoint just meant my key was wrong. I'm uploading a plugin version and got one. Should I go make a new key?**

Check the response body before you do that. The Create Plugin Version endpoint of the Claude Enterprise Plugins API (`POST /v1/organizations/plugins/{plugin_id}/versions`) has its own error code with HTTP status 403: `sandbox_egress_restricted`. You'll find it in `error.details.error_code`. If that value is present, you are looking at this endpoint-specific error, and it is the only one of the endpoint's six specific codes that uses 403. The endpoint can also return the general HTTP errors that any method can. For reference, the credential it accepts is an Admin API key with the `write:plugins` scope.